A publisher is shutting down an old homework-helper app for iOS, yet installed copies keep calling Claude and adding to its bill. It needs a way to cut them off without touching each phone.

The app authenticates with App Attest, so it is registered in the Claude Console as an app integration. Revoking that integration is the way to stop a retired or compromised app. The integration's outstanding tokens are revoked, and devices can no longer request new ones.

The publisher should check two things first. Revocation applies to every bundle ID in the integration, so any other app listed there loses its Claude API access too. It is also permanent. Restoring access means creating a new app integration and updating the app to use the new integration's client ID.